Every infrastructure change at Lena's company goes through a pull request, and reviewers want to read the actual Kubernetes objects before anything is applied. She had been installing into a throwaway cluster just to dump them.

For the `cma-sandboxes` Helm chart, which sets up self-hosted Claude Managed Agents sandboxes, `helm template` does the job without touching a cluster. It runs the same settings checks as an install and prints the rendered objects:

```sh
helm template cma oci://us-docker.pkg.dev/anthropic-public-registry/sandboxes/charts/cma-sandboxes --version <version> --namespace cma -f cma-values.yaml
```

Here `cma-values.yaml` is her settings file and `<version>` is the release's version. With `platform: gke`, the command writes the template and the warm pool at Agent Sandbox API version `v1alpha1`. If her cluster serves `v1beta1`, she adds:

```sh
--api-versions extensions.agents.x-k8s.io/v1beta1
```